Two event-staffing companies have just merged. One built on AWS and the other on Google Cloud, and the combined engineering team wants a shift-scheduling agent that acts with each coordinator's own chat and calendar logins. Their first question is whether that requirement forces the choice of cloud.

It does not. The fit is vaults, which store an end user's credentials for third-party services and are attached to a session by ID through `vault_ids`. Vaults are used through the Managed Agents API, and its status is the same on three platforms:

| Platform | Status | Models |
| --- | --- | --- |
| Claude API | Beta | All models |
| Claude Platform on AWS | Beta | All models |
| Claude Models on Google Cloud (Anthropic managed) | Beta | All models |

Whichever platform the team picks, it works with a beta feature that requires the `managed-agents-2026-04-01` beta header.